A university media technician is planning a Linux program that joins Zoom lectures. Some departments want the video processed, and others do not. He asks whether video tooling has to be installed on every machine.

According to the Meeting SDK Linux reference in the partner-built Zoom plugin (anthropics/knowledge-work-plugins), it does not. The reference treats FFmpeg as optional and gives its purpose as video processing. On Ubuntu 22/23, the command is:

```bash
apt-get install -y libavformat-dev libavfilter-dev libavdevice-dev ffmpeg
```

For CentOS 8/9, the reference lists the same four package names with yum:

```bash
sudo yum install -y libavformat-dev libavfilter-dev libavdevice-dev ffmpeg
```

He can add FFmpeg to the Zoom Meeting SDK machines that process video and leave it off the rest.